`liveArtifactsEnabled` ("Allow Live Artifacts") is a boolean managed-configuration key in Claude Desktop on 3P (third-party mode), available since version 18.57950.0. It lets Claude save live artifacts, which are interactive pages, on users' computers. The key covers live artifacts made in chats, in tasks, and in Code sessions. While it is off, Claude cannot make or change one, and users see only a saved preview of each page, if there is one.